**Q: Can't I just set `CLAUDE_CODE_DISABLE_NONESSENTIAL_TRAFFIC` for our Claude Code gateway users? One variable seems simpler than a set of managed settings keys.**

It's not a substitute. For Claude Code sessions that go through an LLM gateway, restrict features with the managed settings keys meant for that purpose. `CLAUDE_CODE_DISABLE_NONESSENTIAL_TRAFFIC` falls short of them in three ways. It switches off only some of the features that those keys restrict. It also turns off the auto-updater, a side effect beyond the restrictions you were after. And WebFetch stays on when the variable is set.

Keep in mind, too, that gateway sessions aren't eligible for the HIPAA configuration, and the managed keys don't make them eligible.